Changes that a merged pull request makes to yarn.lock, package-lock.json or Cargo.lock aren't analyzed when Claude Code analytics looks for code written with Claude Code. Also skipped are directories such as node_modules/, target/, dist/ and build/, generated code such as minified files, build artifacts and Protobuf outputs, and test fixtures such as mock data, cassettes and snapshots. A name or path that appears auto-generated is what places them among the excluded files of PR attribution, part of the public beta contribution metrics on Team and Enterprise plans.